A single API call produces the codebase, the layouts, the professional copy and the SEO (search engine optimization) structure of a website built in Hostinger's AI-powered builder. The input is the user's own description of what they want. Anthropic's customer case study identifies the model family that reads that description and generates the site as Claude, and says it powers the core of the product, Hostinger Horizons.